**Briefing: The Numbers Reported for Underwriting by AIG Assist**

Underwriting by AIG Assist is the Claude-based tool that the insurer AIG built with Anthropic to process and analyze data from submissions, the requests for coverage that underwriters review. Anthropic's case study of AIG gives figures at three levels, and each has its own scope.

**Company reach.** Eight AIG business lines were using Claude as of March 31, 2026. AIG had brought Underwriting by AIG Assist to eight lines of business and was still scaling it across the company.

**Where the tool was deployed.** The tool shortened submission review time by more than 90% and made it possible to review 100% of applicable submissions. Both figures hold only for the places where it was deployed, and the 100% covers applicable submissions.

**One business.** The most detailed results belong to AIG Lexington's Middle Market Property business, which the case study calls large, fast-growing and one of AIG's largest businesses in North America. As of March 31, 2026, it saw:

- quoted submissions up 30%
- time-to-quote down 55%
- submissions bound up 40%

To bind a submission is to commit to the coverage, so the last figure tracks a later stage than quoting.

The case study words the 30% figure in two ways. Its results list reports a 30% rise in quoted submissions. Its narrative says the tool enabled underwriters in this business to review over 30% more submissions and to quote them 55% faster, also as of March 31, 2026.